`/ai-governance-legal:vendor-ai-review` is a command of the ai-governance-legal plugin in Anthropic's anthropics/claude-for-legal repository. It reviews vendor AI terms against three kinds of position the team holds: training on data, liability, and model change. The plugin's own example is a vendor that has sent AI provisions in its SaaS agreement. Like every output of the plugin, the result is a draft for attorney review.

```
/ai-governance-legal:vendor-ai-review
```